# Troubleshooting: a Claude Code tool call shows "Not run" in auto mode

**Symptom.** In an interactive Claude Code session, a dim row appears under a tool call:

```text
Not run · auto mode's check had no usable answer
```

**Read the underlying message.** Press `Ctrl+O` to open the transcript viewer. The row can stand in for more than one message, so read the text before acting. It can replace a message saying that the server gave no verdict or, outside a remote session, one that starts with `Auto mode could not evaluate`. This entry covers the following one, which showed as a red error before v2.1.296:

```text
<model> is temporarily unavailable, so auto mode cannot determine the safety of <tool> right now. Wait a moment and then try this action again.
```

**Cause.** Auto mode relies on a model to classify actions. That classifier model was unavailable and produced no decision, so auto mode did not approve the action automatically.

**Narrowing it down.** A category in parentheses follows `temporarily unavailable` whenever Claude Code can work out what failed. There are five: `(rate-limited)`, `(overloaded)`, `(server error)`, `(timed out)` and `(connection failed)`. Versions before v2.1.229 never named one.

**Fix.**

1. Try the action again after a few seconds. Claude Code shows Claude the same message, and Claude usually retries without being asked.
2. Leave your settings as they are. A transient failure has nothing to do with auto mode eligibility.
3. Check your connection if `(timed out)` or `(connection failed)` keeps coming back.
4. If the retries go on failing, move to read-only tasks and return to the blocked action later.